A beekeeper's iPhone app keeps hive inspection notes on the device. Its developer wants Claude Sonnet 5 to consult them when asked which colony needs attention, and he expects to write special glue code for Claude.

None is needed. Claude for Foundation Models, a beta Swift package for the OS 27 betas, makes Claude a model in Apple's Foundation Models framework, and the framework's `tools:` array works unchanged. These are client-side tools: your own types that conform to Apple's `Tool` protocol. Pass them to the session, and the framework runs them on the device when Claude calls them.

```swift
let model = ClaudeLanguageModel(name: .sonnet5, auth: auth)
let session = LanguageModelSession(model: model, tools: [HiveNotesTool()])
```

`HiveNotesTool` is the app's own `Tool` type, and `auth` is the app's credential setting. Server tools such as web search are different: they run on Anthropic's infrastructure and are set on `ClaudeLanguageModel`.